Which Mythos version accepts a `status: "running"` tool result on Amazon Bedrock and on Amazon Bedrock (bedrock-runtime) both? Only one is on the two lists for async tools, the Messages API feature for slow tool calls, and it is Claude Mythos 5.1. Its bedrock-runtime support goes through InvokeModel, leaves out Converse, and isn't offered in AWS GovCloud. The model is further supported on the Claude API, Microsoft Foundry (hosted on Anthropic), and Claude Models on Google Cloud in both forms, while Microsoft Foundry (hosted on Azure) and Claude Platform on AWS omit it.